**`WorktreeCreate` and `WorktreeRemove` exit codes in Claude Code**

`WorktreeCreate` and `WorktreeRemove` hooks follow their own exit code rules in Claude Code rather than the usual split between exit 2 and other errors. For `WorktreeCreate`, any non-zero exit code makes worktree creation fail, whatever the hook's JSON says. For `WorktreeRemove`, any non-zero exit code makes worktree removal fail, on the condition that the directory still exists afterward. An exit code of 1 is enough to trigger either failure.